The closing note of the `cold-start-interview` skill, in the employment-legal plugin of Anthropic's claude-for-legal repository, tells users that they can update their practice profile (the plugin's saved configuration) in plain language. It gives two sample requests: "update my playbook to prefer X" and "change my escalation threshold to Y". According to the note, the relevant skill then writes the change, and users can make such a request at any time.